An ad-copy generator carries several old habits. It writes the first words of the model's reply itself, tunes randomness for livelier slogans, and insists that a particular tool be called. Its developer wants to point it at Claude Fable 5.2.

All three habits must go, because Claude Fable 5.2 (`claude-fable-5-2`) has the same API surface as Claude Fable 5.1. Prefill, which means starting the assistant's reply for it, is not supported, and neither are sampling parameters. A forced `tool_choice` (`any` or `tool`) returns a 400.

Other inherited behavior affects the code too. Thinking is always on, and effort defaults to `high`. A response can end with the `refusal` stop reason, so the app needs a branch for it. The cache minimum is 512 tokens. The tokenizer matches Claude Fable 5.1's, with 1M context and 128K max output.